**Withdraw submission**

**Withdraw submission** takes back a plugin that is in review for Anthropic's directory and was never published. It appears in two places on the plugin's page in the developer portal at claude.ai/directory/manage: the page header and the **Settings** tab. Selecting it removes the submission from your list and drops it out of scanning and review, and nothing is published. The withdrawn submission still counts toward the limit of 10 submissions per 24 hours.